**List Tunnel Certificates (Admin API, beta, deprecated)**

List Tunnel Certificates is a beta endpoint of Anthropic's Admin API. Given the ID of an MCP tunnel, it returns the certificates that are registered on that tunnel.

```
GET /v1/organizations/tunnels/{tunnel_id}/certificates
```

The endpoint is deprecated. Its successor is `/v1/tunnels` on the Claude API, and the Admin API route will be removed once a migration window has passed. Code that depends on it therefore has a limited lifetime and needs to move to `/v1/tunnels`.